A cleanup script for Claude Managed Agents archives a memory store, runs again and archives it a second time, then deletes it. How many webhook events result? Two. The first archive emits one, the repeat emits none because the store is already archived, and the delete emits one despite the earlier archival. The events are `memory_store.archived` and `memory_store.deleted`. Environments follow the same rule, with `environment.archived` for the first archive only and `environment.deleted` for the deletion.